**Reply to a cleanup ticket: please don't delete the two old storage locations**

The ticket proposes removing a bucket and a directory that look unused. Each was once the file store of a self-hosted Claude Managed Agents server. A file store is the bucket, or for servers on one host the directory, that holds the contents of Files API files. The Files API is in preview on these servers. I'm declining both deletions for the reasons below.

**Nothing was moved.** Pointing a server at a new store doesn't relocate what it already has. Each file stays in the first store that held it, so an operator who changes stores should keep the earlier one. A database backup can't stand in for it, because that backup doesn't include file contents.

**The old bucket is still in use.** Server A switched from one bucket to another. It can go on reading the earlier bucket for as long as it has access, which is why nobody noticed a problem. Leave the bucket and the server's access to it as they are.

**The old directory is the only way out of a current error.** Server B, which runs on a single host, switched away from a directory. Unlike an earlier bucket, an earlier directory isn't read after the change, and the files in it return a `500` error. The fix is to change the server's store back to that directory. Deleting it would remove the contents that this fix depends on.

**Outcome.** Both locations stay, and they remain in our backup and encryption scope, since the server doesn't encrypt the store. I've asked Server B's owner whether to change back.